Firefox Control is an MCP server, where MCP stands for Model Context Protocol. It gives AI assistants access to four capabilities of the Mozilla Firefox browser: tab management, browsing history, page search and the text content of webpages. The assistant reaches these through a local MCP connection. Firefox Control is listed as a plugin in the Claude marketplace.